Putting legal help within reach of people who can't currently access it is the shared aim of a group of organizations that Anthropic announced as partners. Anthropic identified two of them by name, the Free Law Project and the Justice Technology Association, and noted that others doing the same work were included as well. These partnerships were announced in the article "Claude for the legal industry."